A city-council minutes search tool shows a "will it fit?" meter that converts word counts to tokens with one fixed ratio for every Claude model. The meter reads green for a 700,000-word bundle regardless of the model selected, which is misleading.

The amount of text held by 1M tokens depends on the tokenizer, the component that splits text into tokens. The current tokenizer, introduced with Claude Opus 4.7, fits roughly 555k words, or 2.5M Unicode characters, into 1M tokens. Models from before it fit about 750k words in the same 1M tokens. The 700,000-word bundle is under the older estimate and well over the current one.

The meter needs two ratios, chosen by whether the model uses the current tokenizer. Another rough guide for smaller loads is that 200k tokens is about 150k words. All these figures are approximations.